A fleet-maintenance portal is about to let its agent run work through scripts. The backend lead schedules a sprint to extend the status enum and event parser for whatever new values appear.

No new values are coming. Async tools in Claude Managed Agents (beta, header `managed-agents-2026-04-01`) introduce no status, no stop reason, and no event type. What shifts is timing: the moments when a thread's status changes.

The sprint is better spent on timing assumptions. A thread remains `running` as long as the agent is responding, a script is computing, or the server is running a call, and that holds even if a different call is waiting on you. The session as a whole goes idle only once none of its threads is `running`. A pending parts-order confirmation can therefore coexist with a busy thread.